**Routing Inference hooks errors to the team that can fix them**

Responsibility for an AI security server, the endpoint that gives Claude Enterprise Inference hooks their allow or deny verdicts, is often split. The error types in **Recent errors** on the claude.ai settings page help assign a failure. The circuit breaker mentioned below stops enforcement after sustained server failures; in shadow mode, where denials block nothing, it counts no errors.

**To whoever entered the endpoint URL.** `DlpWebhookBlockedError` says that the URL can't be parsed or isn't `https://` on port 443, so nothing was sent. The breaker ignores it. `DlpWebhookDisallowedAddressError` says that the host in the URL is `localhost`, an IPv6 address, or a private or internal IP address. The breaker does count this one.

**To the network team.** `DlpWebhookTransportError` marks a connection that failed or dropped before a full answer arrived. Candidates include a hostname that didn't resolve, a refused or reset connection, and a failed TLS handshake. A hostname that resolves to a private address lands here as well, not under the disallowed-address type. It doesn't count toward the breaker, and the cause may be a network problem on Anthropic's side.

**To the server's developers.** `DlpWebhookStatusError` means a status other than 200, and it counts. Forward the whole entry, because it can include the returned status and the size of the request body that Anthropic sent, such as `HTTP 413` · `1.3 MB`.

**To none of your teams.** All of the types above are `webhook_error` entries. `DlpWebhookRelayError` is categorized `relay_error`: the failure happened inside Anthropic's systems, usually without contacting your server, and isn't counted.

Include the timestamp in every ticket. Entries omit request content and the endpoint URL, so time is what a team can match against its logs.